A period counts as partial when it runs beyond the last date in the series a tool returned, since that date marks the end of the data's coverage. The merchant agent in Anthropic's anthropics/commerce-agents repository is then either to set the partial period against the matching stretch of the baseline or to tell the operator that a partial period is being compared with a complete one, stating the end date of each. This rule belongs to the `performance-insights` skill.